**Q: What is AP2? It keeps coming up in the fraud-review agent for Claude Managed Agents.**

AP2 stands for Agent Payments Protocol, an open protocol for agent-driven commerce. Its mandates are tamper-evident, cryptographically signed digital objects that prove a user authorized a payment. There are two of them, a Checkout Mandate and a Payment Mandate, and together they form an auditable chain. The Claude Cookbook's MongoDB Atlas fraud-review agent for Claude Managed Agents relies on AP2 because it reviews payments that agents initiated: it checks the mandate through its `verify_mandates` tool before doing any behavioral analysis of the transaction.